**I thought subagents in Claude Code only run if I set them up and call them myself. Is that so?**

No, Claude can delegate on its own. A subagent is a helper that takes a piece of work off your main conversation. Claude Code can send a broad codebase search to Explore, a built-in agent. It can also fork side tasks as long as fork mode is on, which it is by default. Subagents that Claude starts run in the background by default, so your main conversation keeps moving while they work.

Claude decides whether to delegate, and sometimes it does the work itself. When you wanted a subagent and didn't get one, ask for it in your prompt.